The content-strategy skill in Anthropic's Small Business plugin has Claude run pre-flight validation, a check of the QuickBooks business profile, before pulling profit and loss data. Claude calls `company-info` first. If the industry comes back as "Unknown," it asks the user for their industry, saves the answer with `quickbooks-profile-info-update`, and only then calls `profit_loss_quickbooks_account`.

```
Skill: [calls company-info] → Industry = "Unknown"
Skill: "I need your industry to pull the right benchmarks. What industry are you in?"
User: [provides industry]
Skill: [calls quickbooks-profile-info-update] → Profile updated
Skill: [now calls profit_loss_quickbooks_account successfully]
```